**The Claude API says my thinking block is "bound to a different conversation" but doesn't tell me what changed. Now what?**

You have to diff the requests yourself. That 400 error comes from the prefix check in preserved thinking: content before the named `thinking` block changed after Claude produced it, or a thinking block between others was left out or moved. The message names the difference only where the API can tell, so sometimes that sentence is absent.

Pull the request that produced the block and the request that failed, and compare everything ahead of the block. If your app compacts long conversations, check that path early. One known cause is sending a compaction block while the messages that it summarizes are still in the history, because your code never removed them.